**Decision guide: matching a trading-desk need to a Claude use case**

Anthropic's guide "The AI Investment Firm" lists four main ways to use Claude in front-office trading and execution. The need at hand indicates which one applies.

**The need is one of the desk's standard analyses.** The matching use case is running trader analyses in a sandbox, through skills. The guide's examples of such analyses are transaction cost analysis (TCA), markouts, P&L (profit and loss) explain, event studies and venue comparison.

**The need is to understand why execution looks wrong.** This calls for investigating execution problems with an agent that has read-only access to logs, tick data and configuration. Once it has ranked the likely causes, the agent proposes a fix as a pull request, and an engineer reviews it.

**The need is an answer to a cross-asset question.** Here the guide describes answering questions through market-data connectors, and it offers an example for each of three desks:
- A fixed-income desk can ask for bond relative value under a rate shock.
- A digital-asset desk can ask about funding rates and on-chain liquidity.
- An event-contract desk can compare pricing across venues.

**The need is structured data from dealer and broker messages.** The fourth use case fits, which is parsing dealer runs, broker email and chat into structured quotes.